At quarter's end, the owner of a small web design agency finds her list of open opportunities out of date: old finish dates, prices that changed on calls, stages that look wrong. She wants help tidying it and asks what would happen to each item.

The cleanup path of the `crm-autopilot` skill, from Anthropic's Small Business plugin, handles each HubSpot deal field differently. Its reference file, `hubspot-fields.md`, sets these rules:

- `dealstage` is read-only during cleanup. The skill flags discrepancies and never changes it.
- `amount` is flagged if a recent email or meeting implies a change.
- `closedate` is flagged if it is outdated.
- `hs_next_step` is read, and the skill proposes updates to it.
- `hubspot_owner_id` is displayed to the user and never changed.

A stage that looks wrong is therefore reported to her, and moving the deal remains her job.